Grant writers at a housing agency complain that they are timed out while reading long paper files. Their organization owner, Malik, opens **Settings > Config** in the Claude for Government admin portal and raises the session idle timeout to 60 minutes. The complaints continue.

The tenant above his organization has set that timeout to 30 minutes, and the setting is a restriction. A restriction is a limit that each level below the tenant can tighten but not loosen from what the levels above it set, and the tightest of those values takes effect. Malik could set 15 minutes, but 60 has no effect. A longer timeout has to come from the tenant administrator.

One exception applies: values set below a lock don't count. If the tenant locked the setting with **Must use this value**, even a tighter 15 from Malik would be ignored.